Removing one workspace from the set in which a Claude Platform federation rule can mint tokens takes a `DELETE` request naming both the rule and the workspace: `/v1/organizations/federation_rules/{rule_id}/workspaces/{workspace_id}`. Viewing that set or adding to it uses `GET` or `POST` on the shorter path without the workspace ID. Unlike the lists of Workload Identity Federation (WIF) service accounts, issuers and rules, this one arrives complete, with no pages to follow. In the Admin API it is the `/v1/organizations/federation_rules/{rule_id}/workspaces` subresource.